"Hired 20 new people" and "closed 10 new deals" are sample items for a company-wide status report, whereas "shipped feature" and "fixed bugs" are sample items for a mobile team. The contrast illustrates a principle: detail should get coarser as the group being covered grows, from a single team all the way to the whole company. These examples appear in the guide to 3P (Progress, Plans, Problems) updates in the internal-comms skill of anthropics/skills.